**Q: In Claude Code, can a task hook tell which subagent created or finished the task?**

It can, through `agent_id`, on Claude Code v2.1.290 or later. `agent_id` is one of the common input fields that hooks receive. On a `TaskCreated` event it identifies the subagent or in-process teammate creating the task, and on a `TaskCompleted` event it identifies the one completing the task.

Keep both limits in mind when you read it. The version requirement means you need v2.1.290 or newer for this use of the field, and the field may be absent from an event even on a supported version. Have your handler treat a missing `agent_id` as a normal case.